A QA engineer, Noor, is testing an application in which several agents work at once. When a bad number shows up in the output, she cannot tell which agent did what, or when.

The Multi-Agent Research System, the Python `research-agent` demo in the `anthropics/claude-agent-sdk-demos` repository, shows a way to record this. It tracks all tool calls with SDK hooks, functions that intercept each tool call before and after it executes. Four things are captured:

- **Who**: the agent that made the call, such as RESEARCHER-1 or DATA-ANALYST-1.
- **What**: the tool name, such as WebSearch, Write or Bash.
- **When**: a timestamp.
- **Input/Output**: the parameters and the results.

With a record like that, Noor can look for the Bash call made by DATA-ANALYST-1 and compare what went in with what came out.